In a website builder, Claude writes whole HTML pages by calling a custom tool, and the product team wants the tool's input streamed to the preview pane. The backend runs on Amazon Bedrock with an older Sonnet 4.5 deployment, and the first attempt to enable this came back as a 400.

The relevant feature is fine-grained tool streaming, and the field involved is `eager_input_streaming`. It is generally available on the first-party Claude API, Claude Platform on AWS, Amazon Bedrock, Google Cloud Vertex AI and Microsoft Foundry.

Bedrock has a gap between documentation and observed behavior. Its docs list `eager_input_streaming` for all models, yet older deployments have rejected the field with a 400: Opus 4.5 and 4.6, Sonnet 4.0 and 4.5, and Haiku 4.5. The team's Sonnet 4.5 deployment is on that list, which explains the error, so they should leave the field out there or test it on another model.